**Fail or continue when conversation history was edited**

Production code on Claude Fable 5.2 has two ways to handle thinking blocks invalidated by an edit to the system prompt, tools, or earlier messages. Letting the request fail with a 400 error suits cases where a mismatch can only mean a bug, and you watch those errors. Continuing without the affected reasoning is a temporary measure, since output tokens can rise, and you watch `input_transformations`. The two values are:

```text
"error"       (default)
"drop_block"  (stopgap)
```

They belong to `thinking.block_binding.prefix_mismatch_behavior`. Setting it to `"drop_block"` requires the beta header value `thinking-binding-controls-2026-08-01`.